A software company whose customers simply use its Claude-powered product registers them as user profiles without setting an access type, which leaves the default, `application`. In the Python SDK that looks like this:

```python
profile = client.user_profiles.create(
    name="Example Corp",
    external_user_details={"reference_id": "cust-123"},
)
```

A reseller is in the other position, because its customers purchase Claude API access from it. When creating those customers' profiles with `POST /v1/user_profiles`, the reseller sets `access_type: "passthrough"`.